**Since my session store keeps all the transcripts, I figured I'd add `persistSession: false` to skip local files. The TypeScript Agent SDK crashes immediately. Why?**

Those two options conflict, and the TypeScript Claude Agent SDK throws at startup when you combine `persistSession: false` with `sessionStore`. The store is fed from local writes: the Claude Code subprocess writes transcript entries to disk first, and the SDK forwards them to your adapter's `append()`. `persistSession: false` turns off the writes the mirror is built from.

Remove that option. To keep a fresh session from leaving a transcript behind, set `CLAUDE_CONFIG_DIR` in `options.env` to a new, private temp directory, spread `process.env` into `env`, and confirm the run can still authenticate from there. The Python Agent SDK has no equivalent of `persistSession`.